An access token is the credential for reading a flagged message through the Compliance API. It is used instead of a key, so a Compliance Access Key or an Admin API key is the wrong credential for this operation. The rule is specific to flagged-message reading. Keys remain in use elsewhere in the API: any key with the `read:compliance_activities` scope can read the Activity Feed, for example.